A support team manager uploads a skill that compiles weekly ticket summaries, and Claude refuses to let him use it. The skill is marked **Blocked**. He considers uploading the identical files again in the hope of a different outcome.

His company is on the Claude Enterprise plan, and **Blocked** is how skill and plugin security scanning shows a **Failed** result. A banner gives the reason if the scan recorded one. The skill can't be used unless someone allows that version.

Uploading the same files gives the same result. He can instead use the banner's reason to change the files, such as removing a step that sends the summary to an outside service, and upload again. If he thinks the scan is wrong, he can ask an Owner, a Primary Owner, or someone whose custom role has **Libraries** set to **Can manage** to allow the version, where the banner shows that option.